While cleaning up a university library's question-answering service, a developer finds `search-results-2025-06-09` attached to every request. The service runs on the Claude API, with a second deployment on Vertex AI. Nobody remembers why the value is there or whether removing it will break the citations that students rely on.

That value is the beta header for search result content blocks, which let Claude cite retrieved sources with proper attribution. The feature launched in beta on July 3, 2025, and needed the header then. On August 8, 2025, it left beta on the Claude API and Vertex AI, so the header is no longer required on either, and she can delete it from both deployments. Amazon Bedrock followed separately: search result content blocks became available there with no beta header on November 21, 2025.